**Q: I'm new to the Anthropic Terraform provider. When I look up a tunnel's certificates, what information do I get about each one?**

Each certificate comes back as one entry in the `items` list of the `anthropic_beta_tunnel_certificates` data source, and every entry has six attributes: `id`, `tunnel_id`, `fingerprint`, `created_at`, `expires_at` and `archived_at`. All six are read-only strings.

The first two identify the certificate and the tunnel it is registered against. `fingerprint` holds a SHA-256 fingerprint of the certificate. The remaining three are timestamps for registration, expiry and archiving. This example collects one attribute from every entry:

```hcl
data "anthropic_beta_tunnel_certificates" "example" {
  tunnel_id = "tnl_..."
}

output "certificate_ids" {
  value = [for c in data.anthropic_beta_tunnel_certificates.example.items : c.id]
}
```